# How to prepare remote Claude Code sessions for shutdowns, proxies and synced plugins

These steps use changes from Claude Code 2.1.238 (August 20, 2026) and 2.1.239 (August 21, 2026).

**1. Give a self-hosted runner time to wind down.** Version 2.1.238 added a flag that controls what `claude self-hosted-runner` does on SIGTERM, the signal that asks a process to terminate:

```bash
claude self-hosted-runner --defer-shutdown-max-min 15
```

With the value 15, the runner keeps serving its attached sessions after the signal, parks what is left after 15 minutes, and then exits.

**2. Authenticate to an egress proxy.** An egress proxy is a proxy for outbound traffic. Some require a freshly issued `Proxy-Authorization` header on every connection. For those proxies, 2.1.238 gave `claude self-hosted-runner` two options, `--proxy-authorization-command` and `--proxy-authorization-file`.

**3. Review allowed domains for Claude Code on the web.** Version 2.1.239 routed requests from Bash and other tools to non-API anthropic.com hosts, such as www and docs, through the session's network proxy. Your environment's allowed domains applied to those hosts from then on, so check that list if a task fetches pages from them.

**4. Address synced plugins by their suffix.** In cloud sessions, 2.1.239 made plugins synced from claude.ai appear as `name@synced`. Turn one on or off by including the suffix, shown here for a plugin called `formatter`:

```bash
claude plugin enable formatter@synced
claude plugin disable formatter@synced
```

A synced plugin never overrides a plugin of the same name that you installed yourself.